**Emails, Templates and Broadcasts in the Resend Connector: A Comparison**

The Resend connector, listed in the Claude marketplace, handles three kinds of email content. They share some operations and differ in others.

| | Emails | Templates | Broadcasts |
|---|---|---|---|
| Operations | send, list, get, cancel, update, batch send | create, list, get, update, publish, duplicate, remove | create, send, list, get, update, remove |
| Scheduling listed | yes | no | yes |
| Placeholders listed | no | `{{{VARIABLE}}}` | personalization placeholders |
| Visual editor collaboration listed | no | yes | yes |

Listing, getting and updating are common to all three. Cancel and batch send are named only for emails, while publish and duplicate are named only for templates. Broadcasts, which are campaigns, are sent like emails and are created and removed like templates.

Emails carry the longest set of message options. The body can be HTML or plain text, and attachments are accepted as a local file, a URL or base64. CC/BCC, reply-to, tags and topic-based sending are supported as well.

Templates support composing their content, and a placeholder in a template is written in triple curly braces, as in `{{{VARIABLE}}}`. Broadcasts add preview text to their scheduling and personalization features.

Templates and broadcasts are the two kinds tied to the visual editor in the Resend dashboard. An agent opens that link with the tool `connect-to-editor` and closes it with `disconnect-from-editor`, and it can read the content of a draft while collaborating on either kind.